**My Claude Code subagent ran `cd` into a subfolder, and its next command wasn't in that folder anymore. What's going on, and did it move my main session?**

That is how subagents handle directories. Inside a subagent, a `cd` command doesn't persist between Bash or PowerShell tool calls, so a directory change made in one call isn't carried into the next one.

Your main session is untouched. A subagent's `cd` has no effect on the main conversation's working directory.

As for the starting point, a subagent begins in the main conversation's current directory, provided that directory is inside the session's working directories.